**Q: I'd like the deal flow slide from S&P Global's funding-digest skill to have some colored accent bars. Does the skill permit that?**

No. The funding-digest skill, part of the partner-built S&P Global plugin in the anthropics/financial-services GitHub repository, enforces its color rules strictly. Color is never applied to backgrounds, accent bars, decorative shapes or section dividers. Company logos are the only full-color elements on the slide, and they appear as-is. Links to S&P Capital IQ deal pages use muted blue (`2B5797`), the only non-monochrome text color besides the semantic red and green used for negative and standout signals. Apart from logos and links, the slide should look correct when printed on a black-and-white printer. For unclear cases the rule is "When in doubt, leave it gray."